Request logs for a chemistry lab's notebook assistant show each call to the Claude API getting bigger as a session goes on. The graduate student who maintains it wants a switch that would let her send only the newest message, and a labmate has told her one exists.

The labmate is thinking of prompt caching, which does something different. Caching does not stop the conversation from being resent. Each turn of an agentic task still carries the system prompt, the tool definitions and every prior turn, so her logged requests will keep growing after she enables it.

What changes is the price. Everything already cached is repriced to the model's cache-read rate, a small fraction of base input. She should judge the result by cost per completed task rather than by request size, and look up the rate for her model on Anthropic's Pricing page, since it differs by model.